# Review of a README draft for a self-hosted agent service

A teammate drafted a README for a service built on Claude Managed Agents self-hosted sandboxes, a beta feature that runs the agent's tool calls on the team's own infrastructure. Four sentences drew comments.

**Draft:** "Tools run on our hosts, so sessions fall under zero data retention."

**Comment:** Please remove this. Self-hosted sandboxes are ineligible for zero data retention (ZDR). The one carve-out is self-hosted Managed Agents under Legacy ZDR. Sessions hold state, and a transcript remains until we delete it. Tool inputs and outputs also flow to Anthropic's side so the model can act on them.

**Draft:** "Cloud sandboxes lack HIPAA eligibility, but self-hosted ones have it."

**Comment:** This is inaccurate. All Managed Agents sub-features are ineligible for HIPAA, and self-hosted sandboxes are among them.

**Draft:** "These data handling terms concern only session calls."

**Comment:** The scope is wider. The ZDR and HIPAA status covers `/v1/environments` and `/v1/agents` as well as `/v1/sessions`, so the README should name all three.

**Draft:** "Anthropic runs the agent, so Anthropic handles security for the sandbox."

**Comment:** Security for self-hosted sandbox environments is defined by a shared responsibility model. Assigning all of it to one party misstates that arrangement.

**Suggested replacement:** "Our self-hosted sandboxes are not HIPAA eligible and, outside self-hosted Managed Agents under Legacy ZDR, not ZDR eligible. Transcripts persist until deleted. Security responsibility is shared with Anthropic."